**SharedArrayBuffer in the Zoom Meeting SDK for Web**

The zoom-meeting-sdk-web skill, part of the partner-built Zoom plugin in Anthropic's knowledge-work-plugins repository, labels SharedArrayBuffer critical for HD. SharedArrayBuffer is a browser feature whose availability depends on how the page is served, and the skill ties four advanced meeting features to it: 720p/1080p video, gallery view, virtual backgrounds and background noise suppression.

Two HTTP response headers enable it. They are abbreviated COOP (Cross-Origin-Opener-Policy) and COEP (Cross-Origin-Embedder-Policy):

```
Cross-Origin-Opener-Policy: same-origin
Cross-Origin-Embedder-Policy: require-corp
```

A project built with Vite declares the same pair under `server.headers` in its `vite.config.ts` file.

Whether the setup worked can be tested from the page itself. If `typeof SharedArrayBuffer` does not equal `'function'`, HD features will be limited. The `window.crossOriginIsolated` property offers a second check, reporting whether the page is cross-origin isolated.

```javascript
if (typeof SharedArrayBuffer === 'function') {
  console.log('SharedArrayBuffer enabled!');
} else {
  console.warn('HD features will be limited');
}

console.log('Cross-origin isolated:', window.crossOriginIsolated);
```

These headers carry a cost, since COOP/COEP can break navigation. The skill says this is why the official samples use a two-server pattern for development. The first server runs the main app on port 9999, sends no isolation headers and serves index.html, so navigation works normally. The second runs on port 9998, sends the isolation headers and serves meeting.html with SharedArrayBuffer support. Requests to the main server for `/meeting.html` are proxied to the meeting server.